# Decision guide: is `low` effort safe for your Claude workload?

Setting the `effort` parameter to `low` reduces how much a Claude model thinks, calls tools and checks itself. Anthropic's measurements show accuracy losses from about 3 points to 34 points, so no general answer exists. Find the case closest to yours, then test it.

**Coding with tests, on Claude Opus 5.5.** On a SWE-bench Pro subset, `low` solved 87.4% of tasks at $0.11 USD per task. The default, `medium`, reached 92.8% at $0.21 USD, `high` reached 95.3% at $0.29 USD, and a single `xhigh` run reached 96.7% at $0.74 USD.

**Research.** Measure the model you ship. On DeepResearch Bench II, Claude Fable 5.2 gained 3.3 points from `low` to `high` for 3.2 times the cost, and `medium` was not measurably better than `low`. On DRACO, Claude Opus 5.5 lost 13.3 points at `low` relative to `medium`. Because the models and benchmarks both differ, the pair shows that results vary without explaining the cause.

**Defect search.** On one internal benchmark (10 runs per setting), Claude Opus 5.5 dropped 34 points from `medium` to `low` for about a fifth of the cost. Claude Fable 5.2 dropped 4.3 points from `high` to `low` for 37% less.

**Speed as the priority.** Claude Opus 5.5 at `low` against `medium`:

| Benchmark | Time for a typical task | Score |
| --- | --- | --- |
| DRACO | 84% less | 13.3 points lower |
| HLE | 30% less | 3.4 points lower |
| Internal physics problems | 47% less | 14.0 points lower |